Deleting a Claude account can lock a user out of apps they signed up for through Sign in with Claude (beta), since Claude may be their only way in. Before deleting, add another login, such as a password, in each of those apps. Don't count on Anthropic to tell the apps about the deletion, and expect the accounts with them to stay open. Creating a new Claude account may not restore access, because it gets a new ID and an app may treat the person as a new user.